**My error handler drops anything encryption-related as permanent. What should it look for when our KMS is just down?**

**Answer:** Look for a 503 error with the code `cmek_key_unreachable`, and stop treating that one as permanent. The Messages API on Claude Platform returns it when requests fail because the key management service holding the workspace's customer-managed key (CMEK) can't be reached. A CMEK is the key you keep in AWS KMS, Google Cloud KMS, or Azure Key Vault so that Anthropic encrypts your data with it.

You can retry those requests. The error may not appear right away, since requests can keep succeeding for up to an hour before failures begin. Restoring access to the key management service fixes the cause. CMEK comes with Enterprise Frontier Safeguards (beta) or Enterprise Data Controls.